Several third graders on a reading specialist's caseload stumble when reading the class story aloud, and their teacher hopes that extra organizers and guided questions will catch them up. The ELA plan of Anthropic's `k12-lesson-differentiation` skill (anthropics/k12-teacher-skills) carries a warning for this case, called the foundational literacy flag, used in K–5 only and where applicable. It states: "If students cannot read this text aloud fluently, comprehension scaffolds will not close the gap — the prerequisite need is decoding/fluency intervention delivered separately." The flag also sets a limit on reading the text to students: "Read-aloud is an appropriate access bridge while that support is in place, not a substitute for it." Under that guidance, these students get decoding or fluency intervention apart from the lesson and use read-aloud to reach the text in the meantime.